# The smallest federation profile worth committing to a repository

One config file can serve several runtimes when it leaves out whatever differs between them. Consider a repository whose jobs run on two platforms: one mounts the identity provider's JWT as a file, and the other injects it as an environment variable. Both use Workload Identity Federation, which exchanges that JWT for a short-lived Claude API token.

```json
{
  "authentication": {
    "type": "oidc_federation",
    "federation_rule_id": "fdrl_...",
    "service_account_id": "svac_..."
  },
  "organization_id": "00000000-0000-0000-0000-000000000000",
  "workspace_id": "wrkspc_...",
  "base_url": "https://api.anthropic.com"
}
```

**No `identity_token`.** When `authentication.identity_token` is absent, the Claude SDK falls back to the environment. The first platform sets `ANTHROPIC_IDENTITY_TOKEN_FILE` to the token's path. The second sets `ANTHROPIC_IDENTITY_TOKEN` to the literal JWT. Neither needs its own copy of the profile.

**No `version`.** Config and credentials files both carry a top-level `version` string in `major.minor` format, for example `"1.0"`, and the SDK writes it automatically. An author writing a config by hand may skip it, and the SDK reads the file as the current version.

**Safe to commit.** Saved as `<config_dir>/configs/<profile>.json`, this file is non-secret and can be checked in or built into an image. Its counterpart, `<config_dir>/credentials/<profile>.json`, is secret, and the SDK writes it with mode `0600`. If `ANTHROPIC_CONFIG_DIR` points at a directory inside the repository, the credentials path is inside the repository too, so exclude the `credentials` subdirectory from commits and image builds.